Auto mode, the default mode of Code in Claude Desktop, received a breaking change for third-party (3P) deployments in v6.28899.2, released 2026-11-19. On Gateway connections, the provider behind the organization's gateway took over running Auto mode's safety check. When that check returned no result, Code waited five minutes for someone to pick Continue and then ended the turn. Administrators had two responses: check the gateway, or set `inferenceGatewayAutoModeServerChecks` to `false`.